October 15, 2026 is the earliest date on which Claude Haiku 4.5 can be retired; Anthropic states the commitment as "not sooner than" that day. The model's status is Active (legacy), and Anthropic suggests considering a migration to Claude Haiku 5.5. A developer who needs this kind of status and retirement information for any Claude model finds it on Anthropic's Model deprecations page.